**Where to find setup steps for a Claude Code feature**

Someone who has settled on an extension and now needs installation or configuration detail should look for the guide written for that single feature. Claude Code provides one apiece for hooks, MCP, Skills, CLAUDE.md, subagents, dynamic workflows, cross-session messaging, plugins and marketplaces. A developer who wants to automate an action at a lifecycle event would open the hooks guide, while one connecting an external service would open the MCP guide. In both cases the guide contains instructions for setup, worked examples, and the options available for configuration.